When a request for a Claude Tag Bundle Domain (a network rule of a Bundle) fails, the failure may be one of the Claude API's general HTTP errors, which any method can return, or one of the codes listed for the beta Get Bundle Domain endpoint. To read a listed code, for example `claude_tag_writes_not_enabled`, look in the response body at `error.details.error_code`.